**Users connect to different URLs** is the group of options in the Claude connector submission portal for remote MCP servers that aren't reached at one shared address. It includes **Multiple URLs**, a fixed set of labeled URLs, and **URL pattern**, a regular expression that each user's own URL must match. A new submission can use any option in the group. Two conditions come with it: the listing can be published only once it has the **Verified** label, and its review takes longer.